A home-renovation planner holds months of discussion in one message thread. When it grows too long, the developer's plan is to swap the old turns for a summary, or tack the summary onto the end and keep going.

Neither works with threshold compaction, the beta feature that summarizes context when input tokens reach a trigger. A thread is append-only, so earlier turns cannot be replaced. The response that carries the `compaction` block, which holds the summary, is not stored by the API, so it cannot be appended to continue the thread either.

The supported route is a new thread started from the summary: a create request whose first message is an `assistant` message containing only that block. Compaction on threads uses the headers `message-threads-2026-08-12` and `compact-2026-01-12`, and is available on the Claude API, Claude Platform on AWS, and Claude in Microsoft Foundry.